# How to Assess a CLAUDE.md File with the claude-md-improver Process

The claude-md-improver skill, part of the CLAUDE.md Management plugin in the `anthropics/claude-plugins-official` repository, sets out six steps for auditing a CLAUDE.md file.

1. Read the whole file from start to finish.
2. Compare it with the actual codebase. Run the documented commands, either mentally or for real. Check whether each referenced file exists, and verify the architecture descriptions.
3. Give each criterion in the skill's rubric a score.
4. Add up the total and assign a grade.
5. List the specific issues that you found.
6. Propose concrete improvements.

## Scoring Currency after step 2

The comparison in step 2 bears directly on Currency, the 15-point criterion that asks whether the file reflects the current codebase. Award 15 when commands work as documented, file references are accurate and the tech stack is current. Award 10 when the file is mostly current with minor staleness, 5 when several references are outdated, and 0 when the file is severely outdated.

## Red flags to watch for

The skill's quality criteria name seven warning signs:

- Commands would fail because of wrong paths or missing dependencies.
- The file refers to files or folders that have been deleted.
- Tech versions are outdated.
- Text was copied from a template without customization.
- The advice is generic and not specific to the project.
- "TODO" items were never completed.
- The same information is duplicated across multiple CLAUDE.md files.